**`title` option on `query()`**

The `title` option was added to `query()` in version 0.2.113 of the Claude Agent SDK for TypeScript. It sets the session title, and automatic title generation is skipped when it is used. Auto-generation had been adjusted a little earlier: version 0.2.110 made it respect two environment variables, `CLAUDE_CODE_DISABLE_NONESSENTIAL_TRAFFIC` and `CLAUDE_CODE_DISABLE_TERMINAL_TITLE`.